**"Link your Claude organization": the customer's starting point**

"Link your Claude organization" is a button that you add to your own product so that customers can begin approving your app for Linked billing, a beta feature of Claude Platform OAuth. You don't have to design it, because its HTML, colors and logo are ready to copy. Place it where customers manage billing or integrations. A click goes to your back end, which then sends the customer to the approval page at `auth.claude.com`.